`applyFlagSettings(settings)` is a `Query` method in the TypeScript Agent SDK that changes settings on a running session without restarting the query. It accepts any subset of the settings keys. `setModel()` and `setPermissionMode()` are dedicated setters for two keys, and `applyFlagSettings()` is the general form, useful for settings that have no setter of their own, such as tightening `permissions` after the agent reads untrusted input. It works only in streaming input mode, and the Python SDK has no equivalent method.

```typescript
const q = query({ prompt: messageStream });
await q.applyFlagSettings({ permissions: stricterPermissions });
```